To learn exactly what a Seedance 2.0 Reference-to-Video (R2V) job will cost, the QuickDesign skill in anthropics/claude-plugins-community points to a cost command in the QuickDesign CLI:

```bash
quickdesign cost seedance-2.0-r2v -d 12 -r 1080p
```

To see the model's current entry in the registry, it lists the video models and uses `jq` to select the one whose slug matches:

```bash
quickdesign video models | jq '.data[] | select(.slug=="seedance-2.0-r2v")'
```

Both return live values, which is why the skill offers them as the way to check the hard facts about `seedance-2.0-r2v`.